Suppose a `coordinator` agent in Claude Managed Agents (beta) has one listed subagent and an advisor model, and it should keep both while gaining the ability to start workflow runs. The agent entry needs no reformatting. It goes into `subagents.predefined_agents`, next to the advisor setting, and everything is sent together in one agent update:

```json
{"multiagent": {"type": "multiagent_20261001", "subagents": {"type": "enabled", "predefined_agents": [{"type": "agent", "id": "agent_01J8XkN5uT3vHpLqRfWdY2"}]}, "advisor": {"type": "enabled", "model": "claude-opus-5-6"}}}
```

After that request, the agent's type is `multiagent_20261001`, a type that Amazon Bedrock doesn't accept.